**Q: What are "trading comps," and how does Anthropic's initiating-coverage skill go about them?**

Trading comparables, or trading comps, value a company by how similar companies are valued in the public markets. That definition comes from `valuation-methodologies.md`, a reference file of the initiating-coverage skill in the equity-research plugin of Anthropic's anthropics/financial-services GitHub repository. According to that file, the method reflects current market sentiment and relative valuation.

It sets out six steps:

1. Select comparable companies.
2. Gather financial information.
3. Calculate valuation multiples (ratios such as EV/EBITDA or P/E).
4. Analyze and select multiples.
5. Apply the multiples to the target company.
6. Select the appropriate multiple.